Freelance backend developer Aiko has the tools installed and the example folder open. She prefers doing setup by hand and wants to know which steps happen only once before her machine can take agent work.

In the self-hosted Docker demo of Anthropic's claude-quickstarts repository, the one-time setup runs from the `managed-agents/self-hosted-sandboxes/docker` directory:

```sh
ant apply .
cp .env.example .env
```

`ant apply .` creates the self-hosted environment, which is the queue of sessions, along with the agent, and records both IDs in `claude-lock.json`. The copy gives her a `.env` file. Next she mints a key for that environment in the Console by opening Environments, choosing the environment, and going to Keys. She sets that value as `ANTHROPIC_ENVIRONMENT_KEY=` in `.env`.

The key matters because the host's poller claims work with it, and `start.sh` reads it from `.env`.